**How the medication dosing blocks differ on pregnancy and breastfeeding**

Anthropic's medication dosing blocks, the `<medical_guidance>` system prompt texts supplied by model, do not all cover the same ground. The Claude Fable 5.2 block contains child-dosing guidance and nothing else. The blocks for Claude Opus 5.6 and Claude Sonnet 5.6 contain child-dosing guidance too, and they add coverage of over-the-counter medicine warnings for people who are pregnant or breastfeeding.